A platform engineer lets Claude Code work in an infrastructure repository and sits watching every command scroll past. Some commands should never run, some need her judgment, and a few need a corrected argument first.

A `PreToolUse` hook in Claude Code handles all three cases. A hook is a user-defined handler that Claude Code runs automatically at a point in its lifecycle, and `PreToolUse` fires on tool calls inside the agentic loop, except `EndConversation` calls. The hook states its decision in a JSON object named `hookSpecificOutput`. Through that object it can allow the call, deny it, or escalate it to the user. `permissionDecision` carries the verdict (`allow`, `deny`, `ask`, or `defer`) and `permissionDecisionReason` explains it.

The same object can change the tool input before the tool runs, using `updatedInput` directly under `hookSpecificOutput`. It can also inject extra information for Claude with `additionalContext`.